A language-tutoring app sends its questions with `speed: "fast"` and lets the Python SDK resend declined ones to a second model. The developer wants those resends at ordinary speed and is about to write `"standard"` on the backup entry.

For client-side fallback, where the SDK's refusal fallback middleware performs the retry, the value to use is `null`, not `"standard"`. It goes on each fallback entry. In Python it is written `None`, and it removes `speed` from the retry, which then runs at standard speed.

```python
from anthropic import Anthropic, BetaRefusalFallbackMiddleware

client = Anthropic(
    middleware=[
        BetaRefusalFallbackMiddleware([{"model": "claude-opus-4-8", "speed": None}]),
    ],
)
```

With this client, a refused fast mode request goes to Claude Opus 4.8 at standard speed. The `"standard"` value is an option on entries in server-side fallback, where the Claude API does the retry itself.